$8 per million input tokens and $40 per million output tokens are the prices Anthropic stated on October 22, 2026 for a speed-prioritizing way of running Claude Opus 5.5. Customers of Claude Models on Google Cloud (Anthropic managed) can use it as a generally available feature. Its name is Fast Mode on Claude Opus 5.5.